Elena manages a sales-coaching product whose bot sits in on Zoom calls hosted by customers' companies. So far it has joined with only the app's signature, and she is planning the roadmap around any deadline that could lock it out.

According to the Zoom plugin's Meeting SDK bot authentication guide in Anthropic's knowledge-work-plugins repository, that date is February 23, 2026. From then on, a Zoom Meeting SDK app or bot needs an OBF or a ZAK token to join external meetings, alongside the JWT signature that every join requires.

An OBF (On-Behalf-Of) token ties the bot to a user in one specific meeting, and the bot is disconnected immediately if that user leaves. The guide says Zoom introduced it for accountability and transparency. A ZAK (Zoom Access Key) authenticates the bot as a Zoom user without requiring that person's presence. Her team passes either `zak` or `obfToken` when joining, never both.